**Claude names a file it can't open**

Claude may mention a file's name, size, modified time, and link from a SharePoint or OneDrive folder and then be unable to open it. It may likewise report the name, type, and size of an attachment on an unblocked email while refusing the attachment itself. Neither case means blocking has failed. Folder listings and attachment lists keep these details for items whose Microsoft Purview label is on the blocked list, which is a known limit of sensitivity label blocking in Claude (beta, Enterprise plans).